**Safety Case and Transcript storage**, once saved with a bucket, can't be cleared for as long as the Claude Platform on AWS workspace is on Enterprise Frontier Safeguards (EFS, beta). Moving to another bucket starts with asking your Anthropic account team. A second commitment applies to the bucket itself: as soon as a workspace uses it, the bucket is tied to that organization and its storage destination can't be deleted. Treat that tie as permanent.